**A Node.js recipe that a Bun crossword tool doesn't need**

Following a colleague's notes, the author of a crossword-clue generator is about to install an extra package and build an agent object so that his Claude calls travel through a local relay. Those notes were written for Node.js, though, and his tool runs on Bun.

For Bun (1.0 or later is supported), the Anthropic TypeScript SDK's proxy setup is just a URL string. It belongs in the `proxy` key of `fetchOptions`, the object through which the SDK adds runtime-specific options to its requests:

```typescript
const client = new Anthropic({
  fetchOptions: { proxy: "http://localhost:8888" }
});

const message = await client.messages.create({
  max_tokens: 1024,
  messages: [{ role: "user", content: "Write a clue for OTTER." }],
  model: "claude-opus-5-6"
});
```

The colleague's approach, an `undici` 7 `ProxyAgent` placed in `dispatcher`, is the Node.js form of the same feature. Should the generator ever move to another runtime, this part of the configuration changes with it.